**Why a Group Policy can stop Claude Desktop's virtual machine**

*Our GPO only lists a few service accounts under "Log on as a service." I thought that just adds to what each PC has. How would it break Claude Desktop?*

It replaces the list. A Group Policy that defines **Log on as a service** swaps out the accounts on each device for the policy's own list instead of adding to them.

That matters because, on Windows, Claude Desktop's virtual machine runs under an account in the built-in `NT VIRTUAL MACHINE\Virtual Machines` group (SID `S-1-5-83-0`), and this group needs the **Log on as a service** user right. The virtual machine can't start when your policy's list leaves the group out, or when a policy lists the group under **Deny log on as a service**. The app then shows **A Windows security policy is blocking Claude's workspace**.